**Tracing state through a `pause_turn` loop (Claude Messages API, Python SDK)**

When the server-side loop that runs server tools reaches its iteration limit, a response can stop with `pause_turn`. The function below continues such turns for requests that don't enable Resumable Messages (beta).

```python
def run_turn(client, user_query, tools, max_requests=5):
    messages = [{"role": "user", "content": user_query}]
    container_id = None
    for _ in range(max_requests):
        response = client.messages.create(
            model="claude-opus-5-6",
            max_tokens=4096,
            messages=messages,
            tools=tools,
            container=container_id,
        )
        if response.stop_reason != "pause_turn":
            return response
        messages.append({"role": "assistant", "content": response.content})
        if response.container:
            container_id = response.container.id
    return response

tools = [{"type": "code_execution_20250825", "name": "code_execution"}]
```

Consider a code execution turn that pauses twice:

| Request | `container` sent | Result | State change |
| --- | --- | --- | --- |
| 1 | `None` | `pause_turn`, with a container | Content appended, ID stored |
| 2 | Stored ID | `pause_turn` | Content appended, ID refreshed if a container is present |
| 3 | Stored ID | `end_turn` | Response returned |

The `tools` list is identical in all three requests, and no user message is added after the assistant content.

Two variations are worth tracing by hand. First, delete the `container=container_id` argument. Request 2 then starts a fresh container, and whatever files request 1 produced are lost. Second, suppose all five requests pause. The `for` loop ends and the last line returns the fifth response, which is still marked `pause_turn`. Code that calls `run_turn` should therefore check `stop_reason` on the returned value before treating the turn as finished.